**Adding raw data, webinar or whiteboard to a Zoom meeting in Electron**

Raw data, webinar and whiteboard are not required parts of a Zoom meeting embedded in a desktop Electron app, according to the partner-built Zoom plugin for Claude. An app that needs one of these advanced Meeting SDK modules enables it after joining or starting the meeting and binding controllers, and an app that has no use for them can leave them off. The plugin, in the anthropics/knowledge-work-plugins repository, sets out this optional step in its Electron Meeting Embed use case.